**Is memory sync last-write-wins on self-hosted Claude Managed Agents? My agent's edit would be the newer one, so I expect it to be kept.**

It isn't. In a self-hosted sandbox (beta, `config.type: "self_hosted"`), the `EnvironmentWorker` keeps a local copy of each attached memory store and reconciles it with Anthropic's copy on an interval. When a file has been changed by the agent on disk and has also changed remotely since the previous sync, the conflict is settled in favor of the store. At the next sync the worker keeps the store's version, writes it over the local file and logs a warning. The agent's local change is gone at that point, and the warning in the worker's log is where you find out that it happened.